**Decision guide: has the advisor agreed to a save?**

The portfolio-rebalance-review skill in Anthropic's Claude for Financial Advisors plugin runs risk and stress analytics in Step 2b (Portfolio Analytics) on a portfolio saved in an analytics platform such as BlackRock Advisor Center. The plugin has no tool that deletes a saved portfolio, so the skill has Claude get the advisor's agreement before saving one. These questions decide the matter.

*Will this run save anything?* If not, Claude asks nothing. That covers a run that analyses a portfolio already saved, a run where the platform isn't connected, a run with no holdings to build from, and a run whose security search failed.

*Did the advisor agree in their own words, in this conversation?* Five forms count: a yes to the save request; picking the new-save option when asked which portfolio to analyze; accepting the comparison offer made in Step 6; agreement given the same way earlier in the conversation during /pre-meeting; or an unprompted statement such as "save whatever Advisor Center needs".

*Was the yes conditional?* A condition Claude can meet, such as a proxy security or an exclusion, makes it agreement to the save with that condition. A condition Claude can't meet, such as deleting the portfolio afterwards, does not. Claude says in a line that it can't and continues as though no agreement was given.

*Is it only something that resembles consent?* Invoking the review is not agreement. Neither is a "go ahead" given before the request that doesn't mention saving, a request for risk or stress figures made before the advisor was told they need a save, or a standing instruction in the advisor's settings. In each of these cases the skill tells Claude to ask.